# Questions about customer-managed keys on Claude API Workspaces

**What does `external_key_id` do?**
This optional parameter of Create Workspace (`POST /v1/organizations/workspaces`) points to a customer-managed encryption key (CMEK) configuration. Once it is set, the referenced key encrypts data stored for the Workspace. Key configurations come from the External Keys API, and the organization needs CMEK enabled.

**Can I rotate by supplying a new `external_key_id`?**
No. The field is write-once, and a key attached to a Workspace stays attached with no option to detach or replace it. To get fresh key material, rotate the underlying key on your cloud KMS. The ID recorded on the Workspace does not change.

**What value do I pass on Claude Platform on AWS?**
For an AWS KMS key, pass the key's ARN. Your organization's own key has to be single-Region, and its Region has to match the Workspace's Region.

**My key lives in a different AWS account from the Workspace. Can I attach it at creation?**
Not on Claude Platform on AWS. When your organization's key is outside the Workspace's AWS account, updating an active Workspace is the only way to attach it.

**Is the Workspace's `compartment_id` the value used to validate my key?**
That depends on the platform. `compartment_id` identifies the Workspace's encryption compartment, and on Claude Platform on AWS your key is validated against it. For any organization not on that platform, the required key configuration in the CMEK integration guide includes a separate value that is used during key validation.